**Common Patterns in the Zoom plugin's meeting lifecycle example**

The meeting lifecycle example belongs to the rest-api skill of the Zoom plugin, found at `partner-built/zoom-plugin` in Anthropic's knowledge-work-plugins GitHub repository. Under the heading "Common Patterns" it shows three ways to create meetings with the Zoom REST API: a recurring meeting series, a meeting with registration, and a PMI (personal room) meeting. Each pattern builds a different meeting object and hands it to one helper, `createMeeting(accessToken, meetingData)`, which POSTs the object as JSON to `https://api.zoom.us/v2/users/me/meetings`. The three calls appear in separate snippets:

```javascript
const meeting = await createMeeting(accessToken, recurringMeeting);
```

```javascript
const meeting = await createMeeting(accessToken, meetingWithRegistration);
```

```javascript
const meeting = await createMeeting(accessToken, pmiMeeting);
```